Priya maintains a tutoring chatbot on the Claude API. She has been guessing from a few logged requests how often her long system prompt gets reused, and she wants one number for the whole week.

The Messages Usage API (`usage_report/messages`), part of Anthropic's Admin API, supplies the ingredients: uncached input tokens (new input), cache creation tokens (cached for reuse) and cache read tokens (previously cached tokens reused). It takes an Admin API key (`sk-ant-admin...`). After summing each count over the period, the Claude Cookbook's Python example divides cache reads by total input tokens and multiplies by 100:

```python
total_input_tokens = total_uncached_input + total_cache_creation + total_cache_reads
cache_efficiency = (
    (total_cache_reads / total_input_tokens * 100) if total_input_tokens > 0 else 0
)
```

The denominator adds all three input categories and leaves output tokens out. When that total is 0, the cache efficiency is set to 0.